An e-commerce support agent should be able to issue refunds only after it has found the customer's order. The developer currently builds a second loop with a different tool list at that point.

The SDK tool runner (beta), which runs the tools Claude calls, has helpers that change the tool set while the loop is running, on models that support mid-conversation system messages and tool changes:

| SDK | Add | Remove |
|---|---|---|
| Default form (Python) | `add_tools()` | `remove_tools()` |
| TypeScript, PHP | `addTools()` | `removeTools()` |
| Java | `addTool()` | `removeTool()` |
| C#, Go | `AddTools()` | `RemoveTools()` |

Adding and removing share a requirement: the runner must be created with the `inline-tools-2026-09-15` beta, on a platform that accepts that beta. With this in place, a TypeScript version of the agent can call `addTools()` once the order lookup succeeds and `removeTools()` when the refund step is over.